Editing a saved plugin in Claude works the same way as customizing it: open a session with the plugin and tell Claude what to change. You can also edit while using it. Run one of the plugin's skills, and when you spot something to adjust, say so in that same session, for example "add this to the plugin so it's right next time." Claude updates the skill, but you must save the plugin again to keep the change.